The button that a recipe-publishing platform's engineer expected in the Amazon Bedrock console isn't there. Ineligible traffic has already left the AWS account, and the remaining job is to enroll it.

In the console, the card under **Trusted access programs** shows **Opt in** once Anthropic approves the account for zero data retention (ZDR) for end customers. You click it, then click **Opt in** again to confirm. When the button is missing, use the AWS CLI. First check that the status is `eligible`:

```bash
aws bedrock get-trusted-access-program \
  --program-identifier anthropic-zdr-platform \
  --region us-east-1
```

Then opt in:

```bash
aws bedrock put-trusted-access-program-account-enrollment \
  --program-identifier anthropic-zdr-platform \
  --opt-in enabled \
  --region us-east-1
```

The account is opted in when the status is `enabled`. By either route, opt in only after all traffic that isn't eligible has left the account.